**Reading the text of a single project document**

Someone who needs the actual text of one project document, along with its other details, can fetch it with a single GET request to the Claude API. The request targets exactly one document at a time. The Compliance API operation that serves this purpose is named "Get project document content", and its route is `GET /v1/compliance/apps/projects/documents/{document_id}`.